# Worked example: reading the response after archiving a federation rule

An engineer archives the workload identity federation rule `prod-deploy-pipeline` through the Claude API's beta Archive Federation Rule endpoint. She sends the optional `anthropic-version` header (a string) and omits the other optional header, `anthropic-beta` (an array of `AnthropicBeta`). The API answers HTTP 200 with a `BetaFederationRule` object. This excerpt shows its shape, mostly with placeholder values:

```json
{
  "id": "fdrl_01SDCCSbTxrXDpWc1phhtcfK",
  "type": "federation_rule",
  "name": "prod-deploy-pipeline",
  "archived_at": "2019-12-27T18:11:19.117Z",
  "archived_by_actor_id": "archived_by_actor_id",
  "match": {
    "audience": "audience",
    "claims": { "foo": "string" },
    "condition": "condition",
    "subject_prefix": "subject_prefix"
  },
  "target": {
    "service_account_id": "svac_01SDCCSbTxrXDpWc1phhtcfK",
    "type": "service_account",
    "service_account_name": "service_account_name"
  }
}
```

She confirms the object first: `type` is `federation_rule`, and `id` is the ID she put in the request path. Next she checks the nested parts. Under `match` she finds four keys, `audience`, `claims`, `condition` and `subject_prefix`. Under `target` she finds the `service_account` type along with the account's ID and name.

The full object has more top-level fields than the excerpt: `description`, `attributes`, `issuer_id`, `issuer_name`, `oauth_scope`, `token_lifetime_seconds`, `applies_to_all_workspaces`, `workspace_id`, `workspace_ids`, `created_at`, `created_by_actor_id`, `updated_at` and `updated_by_actor_id`.

Two of those fields change as a result of her call. Archiving clears the rule's workspace targeting, so `workspace_id` and `workspace_ids` are emptied.